**From $40.58 to $5.64 a task**

A task that would have cost $40.58 USD on Claude Fable 5.1 came to $5.64 USD, and one at $5.13 USD on Claude Sonnet 5.5 came to $1.05 USD. Both pairs are from Anthropic's internal DeepResearch Bench II runs, in which between 89% and 93% of input tokens were served from the cache. The difference is the discount from prompt caching, the Claude Platform feature that bills repeated context at a cache-read rate. Anthropic presents the numbers as directional only.